**Q: I'm streaming from Claude in Go but also need the finished message afterwards. Do I have to stitch the pieces together by hand?**

You don't. The Anthropic Go SDK can assemble the complete message from stream events. Declare an empty `anthropic.Message{}` before the loop, then pass every event to its `Accumulate` method. With `stream` returned by `client.Messages.NewStreaming`:

```go
message := anthropic.Message{}
for stream.Next() {
	event := stream.Current()
	err := message.Accumulate(event)
	if err != nil {
		panic(err)
	}
}

if stream.Err() != nil {
	panic(stream.Err())
}
```

Call `Accumulate` on all events, including those you don't otherwise handle. It returns an error of its own, which you check inside the loop, separately from the `stream.Err()` check that follows it.